**Q: Our best Claude setup has several latency changes stacked together. How can I tell which ones did the work?**

Take them out one at a time. A measured latency search, which weighs many latency changes to a Claude API workload on an eval, has a stage for this: after the results are chosen, each kept change is removed once. Comparing the setup with and without that change gives its share of the improvement.

Suppose a chosen result keeps three changes. You measure it without the first, then without the second, then without the third, leaving the other two on each time. This stage comes after choosing the two results (best at no more than today's cost, best within the cost limit per task) and before the final re-run.